**Fable, Opus, Sonnet and Haiku only**

Four model families, with Claude Mythos absent, cover concurrent summarization on one AWS offering. An app there that compacts history while still answering users can pick Claude Haiku 5.5, Sonnet 4.6, Sonnet 5, Sonnet 5.5, Sonnet 5.6, Opus 4.6, Opus 4.7, Opus 4.8, Opus 5, Opus 5.5, Opus 5.6, Fable 5, Fable 5.1 or Fable 5.2. The offering is Claude Platform on AWS, where background compaction is in beta through the Messages API.